**Retrieval patterns in the MongoDB Atlas fraud-review recipe**

The Claude Cookbook recipe "Fraud Review Agent with MongoDB Atlas and Claude Managed Agents" (June 2026) presents four retrieval patterns for a Claude Managed Agent that uses MongoDB Atlas:

- vector search
- full-text search
- reciprocal rank fusion
- `$graphLookup`

Each is written as a liftable building block, so a developer can take it out of the fraud-review example and reuse it.